The Zoom plugin's Raw Recording guide gives commands for the raw PCM audio that the Zoom SDK delivers. Playback uses `ffplay` with the `s16le` format, a 32000 rate and one channel. A second command hands `ffmpeg` both raw files, the yuv420p video and the PCM audio, and produces a single MP4 encoded with `libx264` and `aac`, using the `-shortest` flag:

```bash
ffplay -f s16le -ar 32000 -ac 1 audio.pcm

ffmpeg -video_size 640x360 -pixel_format yuv420p -f rawvideo -i video.yuv \
       -f s16le -ar 32000 -ac 1 -i audio.pcm \
       -c:v libx264 -c:a aac -shortest output.mp4
```